**Q: Our agent loop times every shell command. How can we use that to make Claude Opus 5.6 spend less time on builds and test runs?**

Use the timing to trigger a reminder. Claude Opus 5.6 can spend long stretches running tests, builds, and scripts, and Anthropic offers a reminder text that opens with "One of your commands was slow. From now on, make slow commands finish sooner." Your application sends it as a system message, meaning an instruction placed within the ongoing conversation. Send it each time a command runs past 15 seconds, but no more than once a minute. Don't remove reminders afterward; each one stays in the conversation history. The pattern is meant for applications that call the Claude API directly and whose tasks involve long-running commands.